# Design note: updating the cost model when changing computer use versions

**Context.** Our Claude API automation service budgets input tokens per request. The budget was written for an earlier computer use tool version, and we are moving to `computer_toolset_20260801`. The overhead figures differ by version, so the spreadsheet has to change.

**Old assumptions.** For `computer_20251124` and `computer_20250124`, overhead comes in two pieces:

* 466–499 tokens added to the system prompt.
* About 735 input tokens for each tool definition, a figure measured with `computer_20250124`.

Neither number applies to `computer_toolset_20260801`, so both rows are removed for migrated traffic.

**New assumptions.** The toolset bundles several member tools in one declaration. With default members, it adds about 4,590 input tokens on Claude Sonnet 5 and about 4,520 on the other supported models, or about 4,500 as a round figure. That single number already covers the member definitions and the tool use system prompt, so we do not add the system prompt a second time. Standard tool use pricing applies.

**Option considered.** Disabling the `zoom` member through `configs` saves about 410 tokens per request. We apply it to jobs that never zoom.

**Variable costs.** The budget also needs a line for results returned to Claude. Screenshot and zoom images count as image input, and tool execution results consume tokens as well.

**Validation.** Before release, we run representative requests through the token counting endpoint for an estimate. After release, we log the response `usage`, which holds the exact count for each request, and replace the approximate figures with measured ones.